Before rolling out a new restriction, a security engineer at a game studio raises two doubts. Several artists long ago gave a publishing tool a standing approval, and he suspects their old choice might win. He also worries that the restriction only changes which dialog appears on screen.

Claude Desktop on 3P (third-party) settles both. The `toolPolicy` on a `managedMcpServers` entry, which marks each MCP tool `"allow"`, `"ask"` or `"blocked"`, takes precedence over user grants. If he sets the publishing tool to `"ask"`, every call Claude makes needs approval regardless of what an artist granted earlier, and `"blocked"` removes the tool from Claude's session. As for the second doubt, enforcement takes place in the desktop host process, not only in the prompt UI, so the policy is more than a change to the dialog.